For a comic-book publisher's lettering pipeline, a developer is writing three small shell functions: send a script up, see what an agent run produced, and pull a result down. Should all three share one set of headers?

The `/v1/files` calls used with Claude Managed Agents share two headers, `x-api-key` and `anthropic-version: 2026-10-21`. Only the session-scoped listing, the one with `?scope_id=$SESSION_ID`, adds `anthropic-beta: managed-agents-2026-04-01`. The upload (`POST /v1/files`) and the download (`GET /v1/files/$FILE_ID/content`) carry no beta header. In cURL, a two-header base array fits all three, with the beta header added once:

```bash
BASE=(-H "x-api-key: $ANTHROPIC_API_KEY" -H "anthropic-version: 2026-10-21")

curl -X POST https://api.anthropic.com/v1/files "${BASE[@]}" \
  -F "file=@path/to/file.txt"

curl "https://api.anthropic.com/v1/files?scope_id=$SESSION_ID" "${BASE[@]}" \
  -H "anthropic-beta: managed-agents-2026-04-01"

curl "https://api.anthropic.com/v1/files/$FILE_ID/content" "${BASE[@]}" \
  -o downloaded_file.txt
```